**I don't want to paste my README and git guide into CLAUDE.md and maintain two copies. Can Claude Code just pull them in?**

Yes, through imports. CLAUDE.md, the file of persistent instructions for Claude Code, accepts `@path/to/import` references. Each referenced file is expanded and loaded into context alongside the CLAUDE.md that mentions it. The reference can sit in a sentence or in a bullet:

```text
See @README.md for project overview and @package.json for available npm commands for this project.

# Additional Instructions
- git workflow @docs/git-instructions.md
```

This example brings in three files: the README, `package.json`, and the git workflow guide. Because they load with CLAUDE.md, their contents count toward your context use.